Kling 3 Pro responds better than Seedance to camera-motion verbs, according to the QuickDesign skill that accompanies the @quickdesign/cli tool. The skill's examples of such wording are "slowly zooms in", "pans left" and "tracking shot". Its explanation is that Kling produces cleaner cinematic motion when the prompt directs the movement explicitly.